Stopping a watch task in `/tasks` ends Claude's automatic comment replies on that one artifact in Claude Code. An artifact is a live page published from a session to claude.ai, watched for comments in v2.1.228 or later. The stop is durable. Publishing the artifact again doesn't start replies again, and the stop still applies when you resume the session later. You can ask Claude to resume replies on that artifact, but Claude can't always do so.